**Q: What does a theme prompt for Claude look like written out? I'd love a real example before trying my own.**

The Claude Cookbook guide "Prompting for frontend aesthetics" (October 21, 2025) uses a Solarpunk theme. A theme-constraint prompt is text appended to the system prompt to lock in one aesthetic across generations, and this one is wrapped in `<always_use_solarpunk_theme>` tags:

```python
SOLARPUNK_THEME_PROMPT = """
<always_use_solarpunk_theme>
Always design with Solarpunk aesthetic:
- Warm, optimistic color palettes (greens, golds, earth tones)
- Organic shapes mixed with technical elements
- Nature-inspired patterns and textures
- Bright, hopeful atmosphere
- Retro-futuristic typography
</always_use_solarpunk_theme>
"""
```

Its five bullets cover color, shape, pattern and texture, atmosphere, and typography. The palette is warm and optimistic, the shapes mix organic and technical elements, the patterns draw on nature, the mood is bright and hopeful, and the type is retro-futuristic. The guide's Python notebook sends it to `claude-sonnet-5-5` with a request for a renewable energy monitoring dashboard.